**Can I upload my server's binary to the MCP Registry?**

*I've built a Model Context Protocol server and I'd like to push the compiled binary to the official MCP Registry so people download it from there, the way a package registry works. Where's the upload step?*

The official MCP Registry doesn't take binaries, because it is a metadata catalog and not a package registry. Hosting MCP server code or binaries, distributing them, and executing them are all out of scope for the Registry Working Group that runs it. What the registry deals in is a description of your server. The `server.json` format records the server's identity, packages, runtime configuration, and capabilities. Your code or binary has to be hosted and distributed somewhere other than the registry.